**Does the compliance feed expose environment variables or package lists?**

Variable names, variable values and package specs of an Anthropic-hosted environment never appear in the Claude Compliance API feed (`GET /v1/compliance/activities`). What the `anthropic_cloud` config reports is how many there are. Distinct package specs to install are totaled across all package managers in `num_packages`, and the count of variables set is given in `num_environment_variables`. Activities logged before these fields existed may not include them.